**Q: Comparing AI answers by country, language and device. Which Automations.app skill?**

Use ai-search-localized-observation, part of the AI Search & SERP plugin that Automations.app lists on the Claude marketplace (SERP means search engine results page). Its described job is planning: it lays out controlled, repeated observations of search results or AI answers across four kinds of settings, namely geography, language, device and personalization. The listing attaches a condition, which is that the skill does this planning while respecting access limitations. It is one of the plugin's 12 independent skills.